Bidding at a country auction house comes in bursts, with long pauses while furniture is carried in and out. The clerks' assistant sends the whole sale catalogue to the Claude API with prompt caching on, and the first lookup after each pause lags. The developer knows about pre-warming, readying the cache ahead of a request, but cannot predict when bidding will resume.

Pre-warming is not the only choice. Two alternatives cover the same gap after a quiet spell. One is a longer cache duration, or TTL, so the cached prefix lasts through more of the pause. The other is keep-alives, which keep the cache in use while no clerk is asking anything.

None of the three is free: pre-warming, a longer TTL and keep-alives are all billed. The developer should look up current durations and prices, then list each option's cost beside the seconds it saves.